When speed and cost decide the choice among Claude Fable 5.2, Opus 5.6, Sonnet 5.6 and Haiku 5.5, both criteria point to Claude Haiku 5.5. Its prices begin at $0.10 per million input tokens and $0.50 per million output tokens, which are "from" figures. Picking it keeps 1M tokens of context and 128K of max output. Effort defaults to `medium`, reliable knowledge runs through June 2026, and its adaptive thinking lacks the always-on label that the other three models carry.